Sparing users from explaining themselves again at each step, and raising the efficiency and quality of their work as Claude moves among tasks, spreadsheets, and slides, was Anthropic's stated aim for a set of three add-in updates. Those updates were access via Amazon Bedrock, Google Cloud's Vertex AI, and Microsoft Foundry; skills (reusable workflows) inside both add-ins; and conversation context shared among open Excel and PowerPoint files. Anthropic published all three under the title "Advancing Claude for Excel and PowerPoint."